**Q: Can Claude Security ping our Slack when it finds something new? Nobody on my team remembers to check the project.**

It can, using a webhook. Create one under Claude Security settings, and it pushes new-finding events into your own systems. Slack and Jira are two examples of destinations, so an event can reach the channel your team reads or the tracker it already uses.

Webhooks pair well with how Claude Security (beta, Enterprise plans) scans: after the first scan it checks for new commits and scans changes regularly with no fixed schedule, so there is no set time at which to look for new findings.